A front-end developer adding Linked billing to a product doesn't have to work out the button's look from nothing, because Anthropic publishes the HTML and CSS for it along with the colors and the logo. That button is called "Link your Claude organization". Linked billing is the arrangement in which a customer's Claude organization approves an app and is billed for the Claude API requests the app makes on its account. It ships under Claude Platform OAuth, which is still a Beta Service: behavior, parameters and endpoints are subject to change, and production use might not be appropriate.